A food bank wants an agent to reconcile pantry stock every night. The volunteer developer faces two chores: keeping a server alive just to start the agent on time, and handing a password to the database command-line tool, which reads it from an environment variable.

Claude Managed Agents received a feature for each on June 9, 2026. Scheduled deployments ran sessions on a cron schedule, so developers did not have to manage a scheduler of their own. That removes the extra server.

Vaults in Claude Managed Agents gained environment variable credentials the same day. These securely injected secrets into the agent's sandbox for CLIs, SDKs, and other services that authenticate through environment variables. The volunteer stores the database password as such a credential in a vault and creates a scheduled deployment with a nightly cron schedule.